**Is there a dedicated tunnel parameter for Messages API calls?**
*I keep hunting for a field where my tunnel gets plugged in and can't find one. What am I missing?*

The MCP connector is what you're after. It's the Messages API feature for calling remote Model Context Protocol (MCP) servers, and it's also how you use servers reached through MCP tunnels on Claude Platform (research preview). The request body and `anthropic-beta` header follow the standard connector format; only the `url` is specific to the tunnel, with a host of `<subdomain>.<your-tunnel-domain>`. These are the relevant arguments to `client.beta.messages.create` in the Python SDK:

```python
mcp_servers=[
    {
        "type": "url",
        "url": "https://echo.YOUR_TUNNEL_DOMAIN_HERE/mcp",
        "name": "echo",
    }
],
tools=[{"type": "mcp_toolset", "mcp_server_name": "echo"}],
betas=["mcp-client-2025-11-20"],
```

The tunnel doesn't authenticate to your server. If the server needs its own auth, supply it as for any other MCP server; the connector's option for that is `authorization_token`.